**Q: My understanding is that the anthropics/healthcare protocol template puts inclusion and exclusion criteria under Study Design. Have I got that right?**

That placement is mistaken, because eligibility criteria come one section later. In `FDA-Clinical-Protocol-Template.md`, bundled with Anthropic's clinical-trial-protocol skill, Section 4 (Study Design) has four subsections: 4.1 Overall Design, 4.2 Scientific Rationale for Study Design, 4.3 Justification for Dose and 4.4 End of Study Definition.

Inclusion and exclusion criteria sit in Section 5 (Study Population), which has five subsections: 5.1 Inclusion Criteria, 5.2 Exclusion Criteria, 5.3 Lifestyle Considerations, 5.4 Screen Failures and 5.5 Strategies for Recruitment and Retention. Dose justification and the definition of when the study ends stay with design, and recruitment planning goes with population.